What happens to an older Claude model's weights once it is no longer served? Anthropic has committed to preserving model weights for the long term, along with other measures, and it hopes (without giving a date) to offer past models publicly again. These steps mitigate costs that Anthropic recognizes in retiring models to ensure capacity for new releases: forced migration for users attached to a model, lost research access, and risks related to safety and model welfare. The commitments are published at https://www.anthropic.com/research/deprecation-commitments as "Commitments on Model Deprecation and Preservation".